**Analytical headings in transcript-extracts.txt**

`transcript-extracts.txt`, the earnings call notes file of the S&P Global `earnings-preview-single` skill in anthropics/financial-services, contains five headings after its verbatim quotes. Guidance is limited to numbers that management stated, as a range or point estimate. Key drivers each carry a supporting data point, risks are quantified if figures are available, and the file closes by synthesizing what to watch next quarter.

```
=== GUIDANCE (quantitative only) ===
=== KEY DRIVERS ===
=== HEADWINDS & RISKS ===
=== ANALYST Q&A THEMES ===
=== SYNTHESIS: THEMES TO WATCH NEXT QUARTER ===
```